Three teams at a home-security retailer handle declined questions in three ways, and all want the same result: the first try is quick, and the backup runs at the ordinary pace. Copying one team's setting to the others would be a mistake.

On Claude Platform, the first request uses fast mode (`speed: "fast"`), and a fallback is the attempt on another model after a refusal. The setting for a standard-speed fallback differs by method:

| Method | What to do |
| --- | --- |
| Server-side fallback | Put `speed: "standard"` on the fallback entry, or `null` with the `server-side-fallback-2026-07-01` beta |
| Client-side fallback (SDK middleware) | Set the entry's `speed` to `null`, not `"standard"` |
| Your own retry code | Delete `speed` from the request |

With the `server-side-fallback-2026-06-01` beta, a server-side `null` counts as not set, so that team should write `"standard"`.